**My understanding is that Pitch in Claude only does free-form generation: you describe a deck and it invents one. Right?**

That is only half of it. The Pitch plugin's listing in the Claude marketplace names two ways to build a presentation. In the first, you describe what you want and Pitch creates it in the style of your template. In the second, Pitch fills in variables from your data, which the listing presents as the route to precise results. The plugin's tool list includes both `create-presentation` and `create-presentation-with-variables`.